A university lab's sysadmin, Tomasz, is setting up the self-hosted Agent Proxy (public beta) for Claude Code runners on a Linux VM in the basement server room. Nothing there resembles security groups or a network firewall, yet the machine still has to refuse strangers.

A host firewall such as nftables does the job. Tomasz writes the same inbound rules a cloud firewall would hold: the proxy's listener only from the runners' network or a TLS terminator, SSH only from his own network, optionally the health listener for monitoring, and nothing else. He also allows loopback, replies to outbound connections, and IPv6 neighbor discovery.

Three checks complete the work. The firewall must load before the proxy starts. Reloading the firewall service must keep the rules in place. And before he closes his current SSH session, he opens a new connection to confirm that he can still get in.